Reviewing a month of work on a podcast app, Ravi notices three habits. He asks Claude Code to tidy overbuilt code once a feature is done, he asks it to launch the app and try the change, and he sends it digging through old modules, which fills the conversation with material he never rereads.

Each habit matches a common subagent in Claude Code, a scoped helper inside a session with its own context window and tool limits:

- A code simplifier strips needless complexity after the main agent finishes.
- A verifier runs the app and checks behavior.
- A researcher explores the codebase and reports back without flooding the main context.

Ravi defines each in a Markdown file in `.claude/agents/`, with a name, a description of when to use it, and the tools it may touch.